**Q: On which platforms can I get Claude's web fetch through both the Messages API and Managed Agents?**

Three platforms offer both: the Claude API, Claude Platform on AWS, and Claude Models on Google Cloud (Anthropic managed). On each one, the web fetch tool, which retrieves full content from webpages and PDF documents, is available with all models through either API.

Setup differs between the two. In the Messages API, you add a `web_fetch` tool to the request's `tools` and put settings such as `max_uses`, domain lists, `citations` and `max_content_tokens` on it. In Managed Agents, web fetch is part of the agent toolset and is on by default once the toolset is added. Domain lists (with no paths) and `max_content_tokens` work there, while `max_uses`, `citations` and `cache_control` are not available.